# How to check that your Anthropic C# SDK version covers your tool features

Tool support in the Anthropic C# SDK grew across several releases in September and October 2026. Follow these steps before writing tool code.

1. **List the tool features you plan to use.** Separate web fetch, MCP (Model Context Protocol) and toolsets, because each arrived on its own schedule.

2. **Check web fetch.** The `content_too_large` error code for the `web_fetch` tool was added in version 12.47.0 (2026-09-10). The web fetch tool gained `url_sources` in version 12.48.0 (2026-09-15). If you configure `web_fetch` in Managed Agents, a later date applies: that tool config received `url_sources` in version 12.54.0 (2026-10-07).

3. **Check tool definitions and MCP tool lists.** Version 12.50.0 (2026-09-22) added inline tool definitions and MCP tool-list pinning (beta).

4. **Check MCP tunnels.** This feature is a beta. Version 12.52.0 (2026-09-30) added a `transport` object to `Tunnel`, which is read-only, so plan to read it and never to set it. The same release returned the relay `token` in the response that creates a tunnel. That token is one-time, so capture it when you handle the create response.

5. **Check computer and browser toolsets.** Typed tool calls for both arrived in version 12.54.0.

6. **Take the highest version on your list.** An app that uses the web fetch tool's `url_sources` and MCP tool-list pinning needs 12.50.0. Adding the tunnel changes raises that to 12.52.0, and typed toolset calls raise it to 12.54.0.